Ten tools, whose names use five verbs, make up the tool list of one chart-making plugin for Claude. Two use list: `flourish_list_templates` and `flourish_list_visualisations`. Three use get: `flourish_get_template_details`, `flourish_get_visualisation_data` and `flourish_get_visualisation_settings`. One creates (`flourish_create_visualisation`) and one duplicates (`flourish_duplicate_visualisation`). The last three use update: `flourish_update_visualisation_data_bindings`, `flourish_update_visualisation_data` and `flourish_update_visualisation_settings`. The plugin is the Flourish Connector, shown in the Claude marketplace as "Flourish".